`{type: "self"}` copies are copies of the coordinator agent in a multiagent session of Claude Managed Agents (beta). When such a session is created with `agent_with_overrides`, which replaces fields such as `model`, `system` or `tools` for one session, the overrides reach the coordinator and these copies of it. They go no further. Roster agents that are referenced by ID are outside their reach and always run with the configuration they were created with.